Tomasz built an archive job for a university's lecture recordings, and the links he pulls from Zoom fail when he simply opens them. Zoom recording `download_url` values, whether they arrive in an API response or in a webhook payload, are dynamically generated and require authentication, as the API Architecture guide in the Zoom plugin's rest-api skill states. The recommended method is to send a Bearer access token in the Authorization header:

```bash
curl -L -H "Authorization: Bearer ACCESS_TOKEN" \
  "https://zoom.us/rec/archive/download/xyz"
```

When a webhook triggers the download, the payload carries a `download_access_token`, and Tomasz can send that value as the Bearer token instead:

```bash
curl -L -H "Authorization: Bearer DOWNLOAD_ACCESS_TOKEN" \
  "https://zoom.us/rec/archive/download/xyz"
```

The header has the same shape in both cases; only the token changes.